**`drawImage()` in the Zoom Apps SDK Layers API**

`drawImage()` is the Zoom Apps SDK Layers API method for drawing static images such as backgrounds, overlays and borders. The Layers API reference in the partner-built Zoom plugin, part of Anthropic's knowledge-work-plugins repository, gives this signature:

```typescript
drawImage(options: DrawImageOptions): Promise<DrawImageResponse>
```

Only `imageData` is required. The position options `x` and `y` are of type `PixelValue` (a `"Npx"` string, a `"N%"` string or a raw number) and each defaults to `"0px"`. The `zIndex` option is a number that sets stacking order, with a default of `1`.